Supported models for comparing effort levels, where effort sets the tokens Claude spends on a response, number 19:

- Opus: claude-opus-4-5-20251101, claude-opus-4-6, claude-opus-4-7, claude-opus-4-8, claude-opus-5, claude-opus-5-5, claude-opus-5-6
- Sonnet: claude-sonnet-4-6, claude-sonnet-5, claude-sonnet-5-5, claude-sonnet-5-6
- Haiku: claude-haiku-5-5
- Fable: claude-fable-5, claude-fable-5-1, claude-fable-5-2
- Mythos: claude-mythos-preview, claude-mythos-5, claude-mythos-5-1, claude-mythos-5-2

Available levels differ by model, so a comparison on the Claude API should skip any level the model lacks.